Claude Models on Google Cloud (Anthropic managed) and Claude Platform on AWS call the Claude Compliance API with the platform's credentials instead of an API key. A flagged message read is another case that takes no key: it is sent with an access token for flagged messages. When one of these requests returns the bare 404 `Not found`, check that it carries the credential for its case rather than an `sk-ant-api01-...` or `sk-ant-admin01-...` key.